The team behind a travel itinerary planner buys its infrastructure through cloud providers and wants to know whether it can get a hosted Claude agent there, and how mature the offering is. Claude Managed Agents is in beta, and its beta header is `managed-agents-2026-04-01`.

Four platforms offer it, each with beta status:

- Claude API
- Amazon Bedrock
- Claude Platform on AWS
- Claude Models on Google Cloud (Anthropic managed)

The two AWS entries are separate platforms. On Amazon Bedrock, AWS operates the service, while Anthropic operates it on Claude Platform on AWS and on Claude Models on Google Cloud (Anthropic managed). Whichever of the four the travel team picks, it is building on a beta feature.